Cleaning up a CRM (customer relationship management system) can involve finding contacts whose email or phone number is shared with another contact, as well as contacts with no email at all. The Windsor.ai for CRM plugin, available in the Claude marketplace, includes a slash command that shows both groups for that purpose. The command is `/duplicate-contacts`.